**`system content must contain at least one block`**

The `400` message `messages.N: system content must contain at least one block` arises when an LLM gateway removes `output_config.effort` from a `role: "system"` entry that has empty content. Claude Code attaches that field to system messages or empty entries, alongside a beta header, on models such as Opus 5.5, Sonnet 5.5, Haiku 5.5, Fable 5.2 and Fable 5.1. Passing header and field through solves it. Alternatively, `CLAUDE_CODE_DISABLE_EXPERIMENTAL_BETAS=1`, which can go in the `env` block of managed settings, ends both the field and the empty entries. The feature involved is effort set per turn.